**Q: Since enabling vim mode in Claude Code, pressing `/` sometimes gives me a search prompt and not the slash commands. What happened?**

You pressed it while in NORMAL mode. In Claude Code's vim editor mode, `/` in NORMAL mode opens reverse history search, the same interactive search through previous commands that `Ctrl+R` opens.

To reach the command menu from the empty search prompt, press three keys in order:

1. `Esc`
2. `i`
3. `/`

The `i` puts you into INSERT mode, where typing `/` brings up the command menu. You don't need to memorize the sequence, because the empty search prompt displays it as a hint.